**The FiftyOne Plugin: Purpose and Structure**

FiftyOne is an open-source platform by Voxel51. The FiftyOne plugin, which appears in the Claude plugin marketplace, is meant for building high-quality datasets and computer vision models with that platform.

The plugin is made up of 13 specialized skills, and these skills connect to the FiftyOne MCP Server. Through them a user can manage datasets, run model inference, evaluate predictions, find duplicates, visualize embeddings and develop custom plugins. All of this is requested in natural language.

The server connection is also a precondition. The FiftyOne MCP Server, whose identifier is `fiftyone-mcp`, must be running for the plugin to carry out dataset operations.

One group of skills serves people who build on FiftyOne itself. These development skills help with five kinds of work:

- scaffolding custom FiftyOne plugins with operators and panels
- building user interfaces with the VOODO design system
- generating Jupyter notebooks
- enforcing FiftyOne code style conventions
- troubleshooting common issues such as persistence, connections and performance

The word "plugin" has two uses here. The FiftyOne plugin is the marketplace item that supplies the 13 skills. A custom FiftyOne plugin is something a developer creates, with operators and panels, and the marketplace plugin's development skills help scaffold it.